**Q: PlanetScale connector for Claude: which tools browse orgs, databases and branches?**

Seven of the connector's tools list or retrieve those resources. Three are list tools, one each for organizations, databases and branches:

- `planetscale_list_organizations`
- `planetscale_list_databases`
- `planetscale_list_branches`

Four are get tools:

- `planetscale_get_organization`
- `planetscale_get_database`
- `planetscale_get_branch`
- `planetscale_get_branch_schema`

Organizations, databases and branches each have both a list tool and a get tool. Schema has only a get tool, and its name, `planetscale_get_branch_schema`, ties it to a branch. All seven appear in the Claude marketplace listing for the PlanetScale connector, which offers authenticated access to a user's Postgres and MySQL databases.